**Q: Anything in Matt Pocock's Skills for terminology, architecture, or planning big jobs?**

There is a skill for each of the three. In the Matt Pocock's Skills plugin from the Claude marketplace, `/domain-modeling` refines a project's terminology, and the listing describes domain modeling as a way to build a shared vocabulary. Architecture optimization is the job of `/improve-codebase-architecture`. For large work that runs across multiple sessions, `/wayfinder` does the planning. All three belong to the plugin's collection of 21 composable agent skills, and the listing says to use them after running `/setup-matt-pocock-skills` once per repo.